**Server startup problems versus rejected tool calls**

When an MCP (Model Context Protocol) server rejects a tool call, the Rust client from the "Build an MCP client" tutorial forwards the rejection to Claude as a failed `tool_result`, so a retry with other arguments may follow. In the output this shows up as `[... failed: ...]`. A different check applies when tool discovery fails: confirm that the server launches properly and talks over stdio. The error that prompts this check is `Unable to list tools from server`.